**I quote most jobs by going back and forth with customers over email. Am I right that the "[Retiring] Intuit QuickBooks" plugin in Claude can build an estimate out of one of those threads?**

You're right, and it can produce an invoice as well. The `email-to-estimate-invoice` skill turns a customer email thread into a ready-to-send QuickBooks estimate or invoice. Its description says to use it for requests such as "create an invoice from my email thread", and it also mentions asking for an estimate to be drafted from what you quoted a customer. The skill is included in the "[Retiring] Intuit QuickBooks" plugin on the Claude marketplace. That connector leaves the directory on Dec 22, 2026 and stops working in January 2027.